At a game studio, operations lead Kwame wants whoever is paged at night to get a latency graph, a pointer to the repair instructions, and the name of the tool that raised the alarm, all attached to the alert.

A PagerDuty Events API v2 `/v2/enqueue` body has room for these. Besides `routing_key`, `event_action`, `dedup_key` and `payload`, the pagerduty-api skill in claude-tag-plugins shows four more top-level fields: `images`, `links`, `client` and `client_url`.

```json
"images": [{"src": "https://...", "href": "https://...", "alt": "..."}],
"links": [{"href": "https://...", "text": "Runbook"}],
"client": "My Monitoring System",
"client_url": "https://..."
```

Each entry in `images` is an object with `src`, `href` and `alt`, and each entry in `links` has `href` and `text`. Kwame adds the graph under `images`, the runbook under `links`, and his monitoring system's name and address in `client` and `client_url`.